Each customer conversation at a bike-rental company gets a fresh container, launched by a small shell script. Once the team gives the agent long-term notes, every job dies with this line in the log: `the work item carried no sessions token`.

In a self-hosted environment of Claude Managed Agents (beta), that message means the per-session `secret` never reached the SDK worker, which needs it for sessions with memory stores attached. The Go SDK names the same error `ErrSessionMemoryNoToken`. Either the spawn script failed to forward the secret, or memory on self-hosted isn't enabled for the organization.

The team should make the script pass `ANTHROPIC_WORK_SECRET` into the sandbox, where the worker's `handle_item()` (Python) picks it up. An in-process worker, one that polls and runs in a single process, is the useful check: if it still logs the message, the next step is to contact support.